Claude's commercial offerings can, Anthropic believes, be configured by lawyers in a way that maintains privilege and confidentiality. The claim concerns the commercial products and depends on the right configuration and the right practices. It also comes with a limit: it is Anthropic's view and not legal advice. Whether any particular Claude configuration satisfies a practice's confidentiality, privilege or regulatory obligations is a question that the practice should put to its own counsel.